A brand writer at a cybersecurity startup is rewriting the homepage and fears echoing a larger rival. He needs a precise record of what that rival says and how it frames its product.

Two parts of each competitor profile in the `competitive-brief` skill, from the Marketing plugin of Anthropic's `knowledge-work-plugins` repository, provide it. The messaging analysis records the competitor's primary tagline or headline, its core value proposition, 3-5 key messaging themes, a characterization of its tone and voice, and how it describes the problem it solves. The product/solution positioning part records how the competitor categorizes its product, the key features it emphasizes, its claimed differentiators, and its pricing approach if that is publicly available. With those items listed, he can check his draft headline and themes against the rival's.